**Worked example: following a short link with Claude and Linkly**

A marketer has connected Linkly, a link-management and analytics platform, to Claude through the Linkly connector in the Claude marketplace. The connection covers branded short links, link lookup and search, click analytics, custom domains and click webhooks, and all of it stays within the marketer's authenticated Linkly workspace. This example follows one newsletter link and notes which tools, the connector's named operations, relate to each stage.

*Making the link.* The marketer asks for a branded short link to an article. The connector's tool for this is `create_link`, and `update_link` is there if the link needs a change afterward.

*Finding it again.* A week later the marketer has forgotten the exact link. Three tools concern lookup and search: `search_links`, `list_links` and `get_link`.

*Reading the clicks.* Next come questions about performance. Linkly's analytics through Claude include time-series data, so the marketer can ask how clicks moved over time. They also include breakdowns by country, device and referrer, which answer where readers were, what device they used and what referred them. The click and analytics tools are `get_analytics`, `get_analytics_by`, `get_clicks` and `export_clicks`.

*Taking the data out.* For separate analysis the marketer wants unsummarized data. Raw exports are part of the analytics on offer, and `export_clicks` is the tool named for exporting.

*Cleaning up.* When the newsletter series ends, two deletion tools complete the set of seven link tools: `delete_link` and `batchDeleteLinks`.